**Q: I assumed I'd have to install and run the Paddle MCP server on my own machine before my agent can use it. Is that right?**

No. According to the Paddle listing on the Claude marketplace, the Paddle MCP server is a remote, hosted MCP server, so it is not something you run locally. An MCP server is a service that provides tools an agent can call. Your agent connects to this one over HTTPS. Once that connection is made, the listing says, the agent can work with your Paddle account on tasks such as building a pricing model, investigating failed payments, generating reports, and configuring webhooks.